Priya, a support engineer, has been using a command-line tool to work with agent sessions and wants to know what appears when she asks it for a browser view, and where that page lives in the code.

The tool is `ant`, the official CLI for the Claude Platform, kept in the anthropics/anthropic-cli repository on GitHub. The command that serves the browser viewer is:

```sh
ant beta:sessions connect --web
```

What `ant` serves for that command is a single file, `viewer.html.gz`, located at `internal/sessions/web/viewer/viewer.html.gz` in the repository. Because the whole viewer is one file, Priya does not need to look for a tree of separate scripts or stylesheets in that directory. The page her browser loads after she runs `ant beta:sessions connect --web` comes from that compressed file.